Regular scheduling protects an export from two kinds of loss. Retention may take conversations out of the Compliance API first, and a user may delete a chat or remote session, after which its message content is no longer returned. User deletion does not remove a captured local session, whether the user deletes the conversation or the scheduled shortcut, a saved prompt run on a schedule, that launched it. These rules govern Claude in Chrome conversations in Claude Enterprise organizations.